Concert-goers use a venue concierge that reaches the booking system through MCP tools. Its developer worries that a blind resend after a refusal could repeat tool calls that already ran.

The worry applies to the last step of fallback credit recovery. Fallback credit (beta, header `fallback-credit-2026-07-01`) discounts a retry that sends the refusal's token. A retry without that token would run server tools a second time. So, before queuing one, check the refused content for `server_tool_use` or `mcp_tool_use` blocks. In this Python snippet, `attempts` holds `(messages, token)` pairs:

```python
# A retry with no token would run server tools again
types = {block.type for block in response.content}
if types.isdisjoint({"server_tool_use", "mcp_tool_use"}):
    attempts.append((messages, None))
```

When such blocks are present and the retries with the token are rejected, the 400 error reaches the application. The concierge can then show the cost or ask before running the tools again.